**Q: Someone on my team said Claude Opus 5.5 is roughly 40% cheaper than Opus 5, but only for direct token billing and not for usage credits. Right?**

The figure is right, but the exclusion is wrong. Anthropic's page for the "Opus 5.5 for Work" webinar says that Claude Opus 5.5 "costs about 40% less than Opus 5 on typical workloads billed by token, including usage credits." Usage credits are therefore covered by the claim. Two conditions come with the number. It is approximate, since Anthropic says "about 40%", and it describes typical workloads that are billed by token, with Claude Opus 5 as the point of comparison.